A developer at a podcast transcription company pastes an identifier into the Claude Console's **Add key** form, and it is refused. He copied the ARN of the friendly name his team gave the key. A teammate suggests trying a spare key that was set up as multi-Region.

Neither will work. When you add a customer-managed encryption key (CMEK) on Claude Platform on AWS, Anthropic rejects alias ARNs and multi-Region keys. The **KMS key ARN** field needs the ARN of the key itself, and that key must be single-Region.

To get the right value, open the key under **Customer managed keys** in the AWS KMS console and copy its ARN, or take `KeyMetadata.Arn` from the output of `aws kms create-key`. When creating a key in the console, choose **Single-Region key** under **Advanced options > Regionality**.